A birdwatching app has a Claude Managed Agents (beta) agent sort thousands of user sightings by species. The developer's progress counter drops a job the moment any event with "error" in its name arrives, and afterwards more events for that same job keep turning up.

The job is a workflow run, which the agent starts through dynamic workflows for work with many pieces. Only two events change whether a run is open. `workflow_run.created` opens it and `workflow_run.status_ended` closes it. A `workflow_run.error` event is not the end of the run, so the ID stays in the set after one arrives. In the Python SDK, inside the loop over the session's event stream:

```python
match event.type:
    case "workflow_run.created":
        open_runs.add(event.workflow_run_id)
    case "workflow_run.status_ended":
        open_runs.discard(event.workflow_run_id)
```

Here `open_runs` is a `set[str]` created before the loop, and no branch removes an ID on `workflow_run.error`.